An Agent Skill that covers PDF text extraction in Python can do it in approximately 50 tokens by naming the library and showing the code:

````markdown
## Extract PDF text

Use pdfplumber for text extraction:

```python
import pdfplumber

with pdfplumber.open("file.pdf") as pdf:
    text = pdf.pages[0].extract_text()
```
````

A version of approximately 150 tokens that describes the PDF format, explains that a library is required and mentions installing it with pip is the bad alternative. Claude can be assumed to have information about PDFs and how libraries work.